`meetings` is the store for tracked meetings in the meeting dashboard example of the Zoom plugin for Claude (`anthropics/knowledge-work-plugins`). It is a JavaScript `Map` held in memory and keyed by meeting ID. The fetch route, the webhook handler and the status route all share it. The comment directly above the declaration warns that Redis or a database should be used in production.

```javascript
// In-memory store (use Redis/database in production)
const meetings = new Map();
```